Before moving to Seoul to manage a support team, a British operations lead tries to understand how quickly Korean customers expect help. A remark from Eric Davis, Head of AI Tech Collaboration Group at SK Telecom (SKT), gives her a sense of it. In Anthropic's case study on SKT's use of Claude in Amazon Bedrock, Davis said, "Korea is a very urgent society. If you're one minute late, you're ten minutes late." He was describing the high customer service expectations of Korea's fast-paced culture, which the case study says create challenges extending far beyond typical support requirements. Davis also gave a concrete picture of SKT's speed: "If I call in, I can probably talk to a person within minutes versus having to wait on hold for 30 minutes."